Three labels summarize how an invention disclosure fares on each check in Anthropic's first-pass patent screen:

```
✓ clear
🟡 flagged — needs further look
🔴 red flag
```

Every screen receives one of them, accompanied by a short explanation that is not to be padded, and the screens are taken in their listed order. This per-screen verdict format is defined in the invention-intake skill, part of the ip-legal plugin in the claude-for-legal repository.